A small legal team reviews contracts in both directions: on Monday a customer deal for the sales director, on Tuesday a tooling purchase for engineering. The write-ups for these two readers should not sound alike.

The stakeholder-summary skill in the commercial-legal plugin of Anthropic's claude-for-legal repository carries the review's framing into the summary. Each underlying review memo was run against either the sales-side or the purchasing-side playbook, and the summary's voice must match. A purchasing-side summary tells the business owner "here's what we're getting and what we agreed to give up." A sales-side summary says "here's what we're selling and what we're on the hook for."

To find the side, Claude is told to check the review memo, where it should be noted at the top. If the memo does not make it obvious, the skill says to ask the lawyer before summarizing.